The trade-study-report skill in the Claude for Manufacturing plugin requires actual numbers wherever a trade study's winner changes with the criterion weights. Claude is to name the specific weighting where the result flips, not write a vague caveat such as "the ranking is sensitive to weighting." In the skill's example, Option A wins at cost 30% and mass 25% and everywhere cost stays above 27%; below that, Option B takes it. The two are 0.03 apart on the weighted total, "inside the flip zone, not clear of it."